On the Resources tab of the Inspector, the Claude Console session viewer's side panel, a Developer or Admin sees what a Claude Managed Agents (beta) session had to work with. Mounted files, repositories, and memory stores appear at their container paths. Each memory store shows its memories and the changes this session made to them. The tab also lists files the agent wrote to `/mnt/session/outputs` and the skills attached to the session's agents.